The first lesson of "AI Fluency for small businesses", a Claude Academy course, has three learning objectives. Learners define AI Fluency (using AI in efficient, effective, ethical and safe ways) and explain why it matters for small business owners. They articulate their values, goals and constraints so that collaboration with AI becomes more effective. They also identify their objectives for integrating AI tools and capabilities into their business operations.